Megabytes of transcript can arrive in a single `POST` from Anthropic, so even a server that ignores the content should still consume the body. After that, a 200 status with `Content-Type: application/json` and `{"action": "allow"}` completes a valid answer. Those two steps, draining and allowing, make up the smallest working integration for Inference hooks (Claude Enterprise organizations only). The shortcut has a gap: anyone's request is accepted, signed or unsigned. Enforcement should wait until the server verifies signatures.